`state`, `nonce` and the code verifier are three random values that a back end creates anew for every Sign in with Claude attempt (Claude Platform, beta). All three are stored with the user's browser session, and each is used at a later point in the five-step flow:

- `state` is checked on the callback, in Step 2.
- `nonce` is checked while validating the ID token, in Step 4.
- The PKCE (Proof Key for Code Exchange) code verifier is sent in Step 3, when the code is exchanged for the ID token.